**Q: A reviewer left comments on a pull request that I opened from Claude Code days ago. How do I get back to the session that made it without scrolling through my history?**

A: Use the `--from-pr` flag, which Claude Code 2.1.27 added on January 30, 2026. It resumes sessions linked to a specific GitHub pull request, and it accepts either the PR number or the PR URL:

```bash
claude --from-pr 123
```

The link between session and PR may already exist without any work from you. That same release began automatically linking sessions to pull requests when the PR was created via `gh pr create`.